**When JSON parsing fails on a token response**

A back end that parses every reply from `auth.claude.com` as JSON can break in the Claude Platform OAuth beta. The PAR (pushed authorization request) and token endpoints use another format for a too-long parameter, an unrecognized `grant_type`, an outage, or rate limiting. Decide in order, stopping at the first fit. A refresh follows its own refresh-failure handling at any status. A `501` means Anthropic switched the endpoint off, so no retry. A `429` or `5xx` calls for retrying with backoff. Remaining statuses point to a fault in your request. This ordering governs any response lacking a string `error`.